The judge rubric in a Claude Platform eval is the set of criteria given to an LLM judge, a model that scores outputs. It lists specific properties that can be checked, in place of an open question like "which is better?". Two further rules go with it. Candidate text is handled as untrusted data and never as instructions to the judge, and the judge replies in structured output so that parsing its verdict is deterministic.